A family firm called Harrow & Sons has a deck generated with its name in the file's company field. The deck fails its check, yet the same name on the slides causes no trouble.

Anthropic's `pptx` skill (anthropics/skills repository) explains why. The `pptxgenjs` library writes `pres.company` and the `title` of a `defineSlideMaster()` call, which creates a layout, into the XML unescaped. An `&` in either leaves `docProps/app.xml` or the layout unparseable, and the skill's `validate.py` fails. The fix is to write `&amp;` there, and also in the matching `masterName` that slides use to pick the layout:

```js
pres.company = "Harrow &amp; Sons";
```

The deck's own `title`, `subject` and `author`, along with section titles, `objectName`, notes and slide text, are escaped automatically.